**Q: I'm setting up Anthropic's litigation-legal plugin. When I log something new on a matter, which kinds of updates make it stop and ask me about materiality?**

Four event types force a materiality re-check in the `/matter-update` skill, which appends a dated event to a matter's history file in the litigation-legal plugin (GitHub repository anthropics/claude-for-legal). They are substantive events (new facts, a key document, a merits ruling), strategy events (a posture shift, or a settlement offer made or received), risk re-assessments (severity or likelihood changed), and regulatory or enforcement developments. For any event on that list, the skill instructs Claude to always prompt about the matter's `materiality` field and not to let the user move on without an explicit answer.